Protected health information (PHI) doesn't belong in five Claude artifact types, even in an organization that uses the HIPAA-ready configuration, because the business associate agreement (BAA) doesn't cover them. The five are Claude Docs, Slides, Design, Dashboards, and Motion. Such an organization can still use them for work without PHI: after accepting the terms, an owner switches them on from the page at Organization settings > Artifacts.